An automated job in a Claude Console organization may get a 400 with no error code when it tries to give a member the admin role through the Admin API. The credential is one thing to check, since only some can manage admins, which covers inviting, promoting, changing and removing them. One credential that never qualifies, despite carrying the `org:admin` scope, is an access token from a federation rule.